**Comparison: three skills in Data Studio Skills - Automations.app**

Data Studio Skills - Automations.app, a Claude marketplace plugin for Google Data Studio dashboards, includes skills that act on different parts of a report. The table sets three of them side by side, following the plugin's listing.

| Skill | Main action | What it works on | Items it covers |
|---|---|---|---|
| `data-studio-bigquery-source` | Plans | A scoped BigQuery table, view, or custom query | IAM audit and query cost estimate |
| `data-studio-freshness-and-performance` | Diagnoses | Stale, slow, or quota-limited reports | Source lag, caching, query cost, chart load |
| `data-studio-calculated-fields` | Writes and validates | Calculated fields | KPIs, weighted ratios, CASE groups, null-aware comparisons |

Query cost is named for two of the skills, at different moments. With `data-studio-bigquery-source`, the cost is estimated in advance: the skill plans the BigQuery source for Data Studio, audits IAM (identity and access management), and produces the estimate before the source is used. With `data-studio-freshness-and-performance`, query cost is one of four factors to isolate when a report has gone stale, runs slowly, or is limited by a quota. The other three are lag in the source, caching, and chart load.

The `data-studio-calculated-fields` skill has a different subject, namely the formulas inside a report. Someone who needs a weighted ratio, a grouping built with CASE, a comparison that handles nulls (missing values), or a field for a KPI (key performance indicator) would use it to write the field and to validate it.